`PaginatedResponseSchema` in the Canopy build plan is a generic function rather than a fixed schema. It accepts any Zod schema as `itemSchema` and returns an object schema with `items` (an array of that schema), the numbers `total`, `page` and `limit`, and the boolean `hasMore`. The plan, `prompts/canopy/BUILD_PLAN.md` in Anthropic's archived `riv2025-long-horizon-coding-agent-demo` repository, describes a JIRA-like project management app and puts this function in `shared/src/schemas/common.ts`.

```typescript
export const PaginatedResponseSchema = <T extends z.ZodTypeAny>(itemSchema: T) =>
  z.object({
    items: z.array(itemSchema),
    total: z.number(),
    page: z.number(),
    limit: z.number(),
    hasMore: z.boolean(),
  });
```